Noah, a QA engineer, needs a realistic fake permission for the tests of an access review tool. He had been inventing placeholder values and wants a record that matches what the service returns.

The example 200 response of List Compliance Role Permissions in the Claude API gives him one. Its `data` array contains this permission object:

```json
{
  "action": "claude_code",
  "resource_id": "a1b2c3d4-e5f6-4789-a012-3456789abcde",
  "resource_type": "organization"
}
```

Here the permitted action is `claude_code`, the type of resource is `organization`, and the resource's identifier is a UUID. Read together, the entry says that the role is permitted the `claude_code` action on that organization. Noah copies the object into his test fixture and keeps all three values as strings.